When only one part of a Claude artifact (a deck, design, doc or other work built beside the chat) needs Claude's attention, a comment points it to the right place. In a doc, that means selecting the text, adding a comment and including an @Claude mention. Otherwise the steps are to click Comment, click the spot and write what should change, leaving the Send to Claude option checked.